`ant apply` is the Anthropic CLI command for keeping Claude Platform resources as version-controlled files. It accepts these six flags: `--dry-run`, `--yes`, `--force`, `--prune`, `--upgrade` and `--lock-file`. A flag is written after the command name, as this example with `--dry-run` shows:

```
ant apply --dry-run
```